Ten kinds of record sit alongside projects in the data model of a JIRA-like tracker that one Anthropic build plan lays out. Work is held in issues, sprints and boards, people in users, and classification in labels, components and custom fields. Comments, an activity log and saved filters complete the list. The application is named Canopy, and its specification is the file prompts/canopy/BUILD_PLAN.md in the archived GitHub repository anthropics/riv2025-long-horizon-coding-agent-demo.